Sellers on a secondhand vinyl record platform keep asking which of their listings are slow movers and what needs attention today. The platform's developer has no agent code yet and wants an assistant for those sellers first, with nothing for buyers at this stage.

The Claude Code plugin bundled with Claude for commerce, an open-source commerce agent blueprint, has a command for starting from nothing:

```
/scaffold-commerce-agent
```

The command interviews the developer about the stack, plays the plan back, and then scaffolds on the blueprint's reference packages. It can produce a shopping agent, a merchant agent, or both. The merchant agent serves the people running a store, including sellers on a platform, so it is the one to choose here. The plugin reads the cloned repository as its reference, and the repository README has the installation instructions.